**What the last message looks like once job 12 is done**

```json
{
  "role": "user",
  "content": [
    { "type": "tool_result", "tool_use_id": "toolu_01", "content": "Job 12: 227 passed, 1 failed: test_login" }
  ]
}
```

This message used to hold the first `status: "running"` result for the call. Claude's response to it was empty and was omitted, so the final outcome was written over that block, keeping the job number. Had the message contained further blocks, they would be untouched, and a wait call's answer would remain beside the new result to say how the wait ended. The rule covers left-out responses with async tools on the Claude Messages API; check the limits of `thread` first if you use it.